After updating his fleet of Claude Desktop installs, a backend developer who maintains the company's bootstrap server reviews where his response puts the restart window. The server, an HTTPS endpoint that returns each user's configuration, uses the nested response format, `bootstrap-config-v2`, and still has the value at `bootstrap.relaunchEnforcementHours`.

In the nested format, the two timing keys belong under `lifecycle`:

```json
{
  "lifecycle": {
    "relaunchEnforcementHours": 12,
    "configRecheckIntervalMinutes": 10
  }
}
```

The first sets the restart window, and the second sets how often running apps check for a new response.

Timing the move matters. Releases before 1.46388.1 read the window from `bootstrap.relaunchEnforcementHours` and don't read the `lifecycle` path, so he moves the value when the fleet updates. Servers that use the flat format need no edit, because the key name there is unchanged.